**Q: Do the `anthropic-version` and beta headers change per cloud for Update Agent?**

They don't. The Claude Managed Agents Update Agent request (`POST /v1/agents/{agent_id}`) carries the same three headers on Claude Platform on AWS and on Google Cloud (Anthropic managed) as it does on the direct Claude API:

```bash
-H 'Content-Type: application/json' \
-H 'anthropic-version: 2026-10-21' \
-H 'anthropic-beta: managed-agents-2026-04-01'
```

The first declares a JSON body, the second gives the API version, and the third names the Managed Agents beta. You can share this block across scripts for all three platforms. The lines that do vary concern credentials and workspace: AWS adds SigV4 signing, `x-amz-security-token` and `anthropic-workspace-id`, and Google Cloud sends a Google access token in `Authorization`.